**Deciding whether a note for Claude Code is worth writing**

A developer about to document something for Claude Code needs a quick way to tell useful context from redundant text. Information is redundant when two conditions hold together: the code already contains it, and Claude would really go looking for it there. One condition alone is not enough to justify dropping the note, as a fact can sit in the repository without Claude checking that spot. The recommended check is therefore a pair of questions, whether Claude could find the fact by reading the code and whether it would look, with two yes answers meaning the note is omitted.